The onboarding checklist at a 3D print farm has a line asking each customer to email over a public key, so the farm can check that sign-in requests from their AI agents are genuine. That line can go.

With workload authorization grants (beta, available by request), Claude Managed Agents sends the farm's token endpoint a short-lived JWT, and the signing keys are discoverable from the customer issuer, the Anthropic URL that identifies the customer. The order matters:

1. Match the grant's `iss` exactly against a customer issuer already stored. Fetch nothing before this match succeeds.
2. Read `/.well-known/openid-configuration` under that issuer URL.
3. Confirm that the document's `issuer` equals the same URL.
4. Download the keys from its `jwks_uri`.

The customer hands over only the issuer URL, which starts with `https://identity.anthropic.com/issuers/`, through a channel where the farm can confirm their identity.